An orchestra's librarian uses a PHP tool that hands rehearsal schedules to an agent by adding each document to a Claude Managed Agents (beta) session. The tool's author wrote a wrapper whose only job is to state, on every upload, that the attached thing is a file.

That wrapper has nothing left to do in the PHP SDK for Claude API version 2026-10-21. The method that adds a resource to a session is `$client->beta->sessions->resources->add()`, and its `type` argument now defaults to `'file'`. The author can call `add()` directly and leave `type` out.

Keeping the argument for readability is still allowed, on one condition: it has to be the string `'file'`. `add()` no longer accepts an enum case for `type`, so a call that passed one must either switch to the string or drop the argument.